# Decision guide: before you choose a model on Claude Models on Google Cloud (Anthropic managed)

**Is the model offered?** Claude Models on Google Cloud (Anthropic managed) identifies models with the Claude API's own IDs. These are the models it offers:

| Family | Model IDs |
| --- | --- |
| Fable | `claude-fable-5-2`, `claude-fable-5-1`, `claude-fable-5` |
| Mythos (limited availability) | `claude-mythos-5-2`, `claude-mythos-5-1`, `claude-mythos-5` |
| Opus | `claude-opus-5-6`, `claude-opus-5-5`, `claude-opus-5`, `claude-opus-4-8`, `claude-opus-4-7`, `claude-opus-4-6`, `claude-opus-4-5-20251101` (deprecated) |
| Sonnet | `claude-sonnet-5-6`, `claude-sonnet-5-5`, `claude-sonnet-5`, `claude-sonnet-4-6` |
| Haiku | `claude-haiku-5-5`, `claude-haiku-4-5-20251001` |

Two IDs include a date: those of Claude Opus 4.5 and Claude Haiku 4.5.

**Where is the model in its lifecycle?** The offering follows the Claude API's lifecycle schedule, so the Claude API's deprecation dates are the ones to plan around. Claude Opus 4.5 is marked deprecated.

**Can your organization call it?** Access depends on your Anthropic organization. Asking for a model that the organization has no access to produces a 404 `not_found_error`.

**Do you have a zero data retention (ZDR) arrangement?** If you do and your choice is Claude Opus 5.6 (`claude-opus-5-6`), verify that the arrangement applies to that model before the first call.

**Do you want US-only inference?** That choice is made in the request: set `inference_geo: "us"` on each one. The client's location setting, read from `ANTHROPIC_GOOGLE_CLOUD_LOCATION`, is separate from where inference runs. It defaults to `global` and should stay at that value.